**Our team only ever talks about TestDino releases by short labels like MS-12. Do I have to dig up the internal ID before Claude can fetch one?**

No, you can use the short label. In the TestDino release tools, the `releaseId` parameter, which identifies a particular release, accepts either the internal ID or a counter-style ID like `MS-12`. The `testdino-releases` skill in the TestDino plugin states this among its important details and repeats it in its description, which says it accepts counter-style IDs like MS-12. A request such as "show details for release MS-12" gives Claude a specific `releaseId`, and that is one of the cases in which the skill directs it to `get_release`.